**We're designing the admin page and help article for our connector's auto-connect support. Since Okta is the provider that works now, should we just call the setting "Okta issuer" and write an Okta guide?**

Keep both neutral. Auto-connect is Claude's name for Enterprise Managed Auth (Team and Enterprise plans). Identity provider-issued assertions, the signed JWTs that a customer's identity provider issues for Claude to exchange, work with Okta today, but connectors that accept them should be built for any identity provider.

That means leaving provider names out of your setting names and out of your error messages. For the setup documentation, start with the general steps that apply to every customer, then follow with a short section for each provider. Okta's details belong in one of those short sections.